**Q: I've run plenty of expression analyses, and my understanding is that with the Synthesize Bio plugin for Claude I just describe a comparison in words and a model produces the data. Have I got that right?**

Yes, that matches how Synthesize Bio's listing in the Claude marketplace describes it. You describe the experiment in a natural language prompt, and the listing gives two sample descriptions: "tumor vs normal lung tissue" and "KRAS knockout vs control". The platform then generates human expression profiles with its Gene Expression Model, known as GEM. Synthesize Bio calls those profiles realistic, which is its own characterization of the output. The listing also invites users to "Describe any experiment", so the two comparisons are illustrations rather than a fixed menu.